**Building a fresh backend integration with the Claude API. It isn't "mine" personally, so Not linked seems like the natural pick for Linked account, right?**

Avoid that one. **Not linked** creates a legacy workspace key, which shouldn't be used for new integrations. The **Linked account** setting in the Claude Console decides who a Developer API key acts as, and it has three options:

- Your own name, marked **(you)**, produces a personal key.
- A service account produces a service account key. Only organization admins can pick one.
- **Not linked** produces the legacy workspace key.

For new work, choose between the first two. If you want the key to act as a service account and you aren't an organization admin, an admin has to make that selection.